An agent running from a Claude Managed Agents deployment can be told how to use each memory store that is attached to its sessions. The guidance is set per attachment and ends up in the memory section of the system prompt, with a limit of 4096 characters. In the beta endpoint `POST /v1/deployments`, it goes in the optional `instructions` string of the `memory_store` entry inside the `resources` array.